AI Fluency for pK-12 Educators is the main course behind Claude Academy's AI Fluency for pK-12 Train the Trainer. An educator who completes it comes away with three things: the 4D Framework, the guardrails, and the judgment needed to use AI well in their own practice. Together these form the foundation on which the Train the Trainer course is built.